**Q: Getting `--json-schema must be a JSON object` from Claude Code. Yesterday it was `is not valid JSON`. Difference?**

They come from two separate checks that Claude Code runs on the `--json-schema` value before it tries to compile the schema:

- `Error: --json-schema is not valid JSON` means the value can't be parsed as JSON at all.
- `Error: --json-schema must be a JSON object` means the value parses as JSON but isn't an object.

So yesterday's value didn't parse, while today's parses and has the wrong top-level type. Pass a JSON object. A value that clears both checks goes on to compilation, where a faulty schema produces a third message, `Error: --json-schema is not a valid JSON Schema`, followed by the validator's diagnostic.